**Q: I've handled preservation notices for years and I'm wary of automating them. What makes `/legal-response hold` in Anthropic's Legal Productivity Plugin back off from its template?**

For discovery holds, meaning litigation hold notices, the legal-response skill lists seven escalation triggers, which are conditions under which Claude is told not to produce a templated response:

1. The matter involves potential criminal liability.
2. The preservation scope is unclear, disputed or potentially overbroad.
3. There are questions about whether certain data is within scope.
4. Prior holds exist for the same or a related matter.
5. The hold may significantly affect ongoing business operations.
6. The hold conflicts with regulatory deletion requirements.
7. A custodian, a person who needs to preserve material, objects to the hold scope.